**Worked example: matching an analyst's requests to Pigment plugin skills**

Consider an analyst whose team keeps its business data in a Pigment workspace. She looks through the Claude marketplace and finds the Pigment plugin, which is listed under the Data and Databases categories. The listing shows the developer tier Verified, which tells her that Anthropic has verified the identity of the plugin's developer. The plugin works through natural language, so she states her requests in ordinary sentences.

**First request.** She wants to explore figures that are already in the workspace. The relevant skill is `analyzing-pigment-data`, because its description instructs that it always be used when existing workspace data is queried, explored or analyzed. Its coverage includes how queries are formulated and how ambiguity is handled, together with data concepts, analysis patterns and the analysis workflow.

**Second request.** Her team is unsure how to divide its work among several Pigment applications. Existing data is no longer the subject, and the question concerns design. It matches `architecting-multi-application-solutions`, a planning skill whose uses include deciding how work is split across applications.

**Third request.** She asks for help planning Test & Deploy across environments. The same planning skill applies, as it would if she asked for a design of Hub-and-spoke data flows.